Debugging an auction-catalogue agent, an engineer dumps a Claude Managed Agents session's history with the TypeScript SDK:

```ts
for await (const event of client.beta.sessions.events.list(session.id)) {
  console.log(event)
}
```

In the output sits the token for the image-hosting service, exactly as a colleague typed it into an early chat message.

This is how sessions work. Prompts and messages are stored in the session's event history, `events.list()` returns them, and they are also included in compaction summaries. A key placed in a prompt or message is therefore persisted and readable through the API for as long as the session lives, so such text must never carry API keys.

The token belongs elsewhere: in a vault `environment_variable` credential for a cloud environment (not yet supported in self-hosted sandboxes), or on the engineer's own host, behind a custom tool whose calls the host process executes and answers with `user.custom_tool_result`.